The `/review-commerce-agent` command in the commerce-builder Claude Code plugin sets three steps to follow each row that it converts from its conversion table, the row-by-row comparison of an agent with the anthropics/commerce-agents reference. The eval suite runs. Turn two of a conversation shows cache reads, and the commerce-prompt-caching skill says where to find them. The decision record is updated, meaning the section of the project's `CLAUDE.md` headed `## Commerce agent decision record`.